When a Zoom Meeting SDK integration in Unreal returns a 401 or rejects its signature, three places are worth checking: the app credentials, which may not match; the clock, which may be skewed; and the claims that the backend put into the signature. That mapping is the opening branch of the fast decision tree, a short symptom-to-cause list in the Zoom plugin's Meeting SDK Unreal 5-Minute Preflight Runbook in Anthropic's knowledge-work-plugins repository.